# Briefing for Security and IT Admins: Claude Cowork Pilots

**What is being piloted.** Claude Cowork is an office agent that reads local files and connects to enterprise systems. In Anthropic's guide "Deploying Claude across your organization," the getting-started phase involves only a handful of people. They move from asking Claude questions (Level 0) to giving Claude a real folder of work and receiving a finished deliverable (Level 1). Building skills or plugins comes later. The aim for now is to identify two or three workflows where the win is obvious enough that people want to encode it.

**When the review happens.** Because of that access to files and systems, the guide places the security review ahead of the pilot and advises completing it before users are waiting on it.

**What the review covers.** The guide expects security teams to want to understand three things: the data boundaries, the connector permission model and the auditability options.

**How activity can be exported.** Claude Cowork supports OpenTelemetry. Admins can use it to send usage and tool activity to the backend that the organization runs, and the guide names Datadog and Splunk as examples.

**Who provisions plugins.** The guide recommends doing this at the admin level. Its concern is shadow AI, which arises when individuals adopt AI tools without oversight and an organization ends up with dozens of private workflows that nobody can see, audit or improve. According to the guide, admin provisioning makes teams consistent, applies security controls from the first user, and leaves one place from which to push an update when a workflow improves.